A coffee importer's agent can look up lot prices and can also place purchase offers, the latter under a stricter permission policy. Before asking it to evaluate two hundred green-coffee samples with many helpers, the developer wonders whether those helpers could gain extra powers or skip that policy.

With dynamic workflows in Claude Managed Agents (beta), the agent writes a program that runs other agents, and any agent that the program defines itself is called inline. An inline agent's tools, MCP servers, and skills are a subset of those of the session agent (the agent the session runs), so nothing outside that set shows up. Each tool keeps its permission policy, which means the offer tool is governed the same way inside the run. One assumption to avoid: an inline agent gets all of them, but the API doesn't guarantee that, so the product shouldn't depend on every helper having the full set.